`docker-compose.yml` is replaced when you upgrade self-hosted Claude Managed Agents. Two kinds of credential edit live in that file: variable names added to the `environment:` list of the `cma-server` service, and credential file lines added to the `x-server-mounts` list. The new release's file doesn't carry them over, so make the same edits there before you start the new release's stack.